**`tool_choice` trick no longer usable for the advisor**

*My old habit is forcing a tool with `tool_choice`. Now on Claude Sonnet 5.6 with the advisor tool (Claude API, beta). How do I trigger a consultation?*

Ask for it in the prompt. Claude Sonnet 5.6 rejects forced `tool_choice`, and so do seven other executors (the request `model`): Claude Sonnet 5.5, Opus 5.6, Opus 5.5, Fable 5.1, Fable 5.2, Mythos 5.1 and Mythos 5.2.

With any of those eight, leave out the forced `tool_choice` and write an instruction such as: "Before you start the migration, consult the advisor about the order of steps." This nudges the call instead of compelling it, so look for an `advisor_tool_result` block in `response.content` to confirm that a consultation took place.